Paidsync is the name of the connector bundled with Google Analytics Skills by PaidSync.ai, a Claude marketplace plugin for Google Analytics 4 (GA4). The connector connects to mcp.paidsync.ai. It is what lets the plugin's skills work with GA4 live, as an alternative to working from GA4 exports that the user provides.